**Q: How do platform clients in anthropic-sdk-typescript hold their own settings, and what about API resources that the platform doesn't offer?**

The platform clients are the ones in `packages/{aws,bedrock,foundry,google-cloud,vertex}-sdk`, which are released as separate packages. Each keeps its own state in private fields. When the client is copied, its override of `withOptions` carries that state into the copy.

For a resource that the platform doesn't serve, the client defines a getter that throws. Accessing such a resource on the platform client therefore raises an error at the point of access.